**How a Claude Managed Agents session appears in an OpenTelemetry trace**

OpenTelemetry describes work as a trace, the full record of one request through a system, made of spans, each a single step. A Claude Managed Agents session contributes two main kinds of span: one for every Sessions API request, and one `anthropic.session.turn` span for every agent turn.

Parentage follows cause. When a request starts a turn, the turn span is a child of that request's span. The child can outlive the parent, so a turn may keep running after the server span of the request that started it has ended.

Inside a turn span sit the steps that the agent took:

- an `anthropic.model_request` span for each model request
- a tool span for each tool that the Claude API runs, such as `anthropic.tool_use bash` with `gen_ai.tool.name` = bash, apart from certain exceptions listed for tool spans in the OpenTelemetry span reference
- a span for each outcome evaluation
- possibly a nested `anthropic.session.turn` span, for a turn on another thread

The request spans come from two places. With SDK tracing and API tracing both set up, each request has a CLIENT span from the Anthropic SDK, and beneath it a SERVER span with the same name from the API. The SDK's session tool runner lists and streams the session's events, which show up as `anthropic.sessions.events.list` and `anthropic.sessions.events.stream`. A call to `sessions.events.send`, whether it carries a user message or a tool result, shows up as `anthropic.sessions.events.send`.

The client spans, along with `anthropic.custom_tool_use` spans, are emitted by the SDK running in your application. They exist only when SDK tracing is set up.